# How to run a first connector file transfer test in Claude Code

File transfers let a tool on your remote MCP server receive a file from Claude (an upload) or return one (a download). They use the experimental MCP extension `io.modelcontextprotocol/files`, so expect breaking changes.

**Before you start.** Testing with Claude requires a published Connectors Directory listing with approved hosts, and you get a listing by submitting your connector. Your Claude account must also have file transfers.

1. Open claude.ai/customize/connectors/yours. If you added the connector by URL, remove it, and then add it from the directory.
2. Run `/mcp` at the Claude Code prompt and look for other entries for your server, such as one from a plugin or an administrator. Claude Code uses such an entry in place of the connector and lists the replaced connector as hidden. Turn the entry off in `/mcp`. If you added it yourself, remove it in your terminal:

   ```bash
   claude mcp remove NAME
   ```

3. Start the newest Claude Code version from the `latest` release channel. If Anthropic gave you a version to test with, install that one instead and turn off auto-updates.
4. Sign in with the Claude account that you added the connector to, with no API key set.
5. Quit, open a new terminal, and start an interactive session. Stay out of plan mode and Don't Ask mode.
6. Ask Claude to send a test file from the folder where you started Claude Code to your tool, or to get a file from your tool.
7. Approve the tool call and the transfer when Claude asks.

**What success looks like.** An upload leaves the file in your product. A download means that your storage has served a `GET` for the file.